**The `files` value for plugin eval graders**

`files`, used as a `regex` grader's `target` or an `llm` grader's `focus` in `claude plugin eval` (Claude Code v2.1.269 or later), is the list of paths Claude created during the run, one per line. It doesn't include the contents of those files. It also leaves out files that a scaffold script created and files that Claude only modified.

```yaml
---
type: regex
pattern: summary
target: files
---
```